A support engineer named Kofi keeps getting bug reports about his team's Linux video client with no logs attached, and he wants logging switched on at startup. In the Zoom Video SDK for Linux, startup settings live in the `ZoomVideoSDKInitParams` struct. The bool `enableLog` turns logging on, and `logFilePrefix` sets the log file prefix. The `domain` field is required and takes `"https://zoom.us"`. The same struct has `enableIndirectRawdata`, a bool for indirect raw data access, and `extendParams`, a pointer to a `ZoomVideoSDKExtendParams` struct whose fields include `speakerTestFilePath`. These definitions come from the Linux API reference of the partner-built Zoom plugin for Claude.

```cpp
void fill(ZoomVideoSDKInitParams& params,
          ZoomVideoSDKExtendParams* extra,
          const zchar_t* prefix) {
    params.domain = "https://zoom.us";
    params.enableLog = true;
    params.logFilePrefix = prefix;
    params.enableIndirectRawdata = false;
    params.extendParams = extra;
}
```